**I'd like to attach evidence to my pull request fixing dropped reasoning on Claude Opus 5.5. Is there anything from the replay run that I can include?**

Yes: the `--json` output of `drop_block_probe.py`, the script that replays captured requests against the Claude API to test preserved thinking (the check that a `thinking` block's preceding conversation was not edited). That output carries request ids, statuses, entries, headers, digests, token counts and file names. Message content is absent from it.

One step comes first. Search the output for part of your API key or token, and share it only after that search. The captures themselves are a separate matter and must never be committed.